**How a profile was created tells you its auth mode**

Running `ant auth login` with the `ant` CLI, or signing in to a Claude Console account without creating an API key, leaves you with an Anthropic profile (a named credential configuration file) whose auth mode is `user_oauth`. Configuring a profile for Workload Identity Federation instead gives it the auth mode `oidc_federation`. Claude Code works with profiles in either of these modes, and for the active profile the mode decides whether it outranks a working claude.ai login.